**Need two things for the Anthropic Rust crate: a full method list and info on timeouts. Where?**

They're in two places. After you install the `anthropic` crate, Anthropic's beta Rust SDK for the Claude API, its source sits on your disk under `~/.cargo/registry/src/`. Inside the crate's folder, `api.md` is the listing of every method, and the `examples/` directory holds complete programs rather than fragments.

Timeouts and similar topics are covered online, on the Rust SDK page:

```
https://platform.claude.com/docs/en/cli-sdks-libraries/sdks/rust.md
```

Since the SDK is in beta and a minor release can alter its interface, the local copy is handy because it belongs to the version you actually installed.